**`icon` and `favicon` in `ArtifactInput` (TypeScript Agent SDK)**

`icon` is a publish field of the `Artifact` tool, which hosts a local `.html` or `.md` file as an artifact page. Its value is one short generic word, such as `chart` or `map`, that selects the artifact's browser-tab icon. Claude includes `icon` on a first publish and omits it on an update, so the stored icon stays. The `favicon` field is deprecated, and Claude omits it.

```json
{ "file_path": "sales.html", "icon": "chart" }
```

`Artifact` is off by default in Agent SDK sessions, and API-key sessions do not meet the conditions for publishing.